**New to Claude Code here. If I close my terminal, does my session die? And if I attach to one from agent view, does it turn into a normal session?**

The first answer depends on how the session started. One you launched by running `claude` directly is bound to that terminal and ends when the terminal closes, unless you send it to the background first.

As for attaching, nothing about the session's kind changes. Every session listed in agent view, the research-preview screen opened with `claude agents`, counts as a background session whether you're attached to it or not. Background sessions are full conversations that keep running with no terminal attached.